What becomes of a Claude structured outputs request whose JSON output schema cannot be compiled right away? It may fail with a 529 `overloaded_error` because the API is busy compiling, or with a 429 coded `schema_compilation_rate_limit_exceeded` because the organization's compile time is spent. In one setting the API itself tries the request again, stopping at expiry: when the request is part of a batch. Claude 5.5 and earlier models differ on some rules.